Plugins disappearing from members' devices after a configuration edit was an intended result of a Claude Desktop update dated 2026-08-18. In a third-party (3P) deployment, an administrator who dropped the organization plugins endpoint from the configuration also cleared the plugins delivered through that endpoint. Removed plugin marketplaces had already worked this way, and v1.32885.1 extended it to organization plugin delivery.